Claude Haiku 5.5 undercuts Claude Sonnet 5.6 on price and beats it on comparative latency. Haiku 5.5 starts from $0.10 input / $0.50 output per million tokens and is rated Fastest, while Sonnet 5.6 costs $2 / $10 and is rated Fast. Haiku 5.5's reliable knowledge cutoff, the date through which its knowledge is most extensive and reliable, is June 2026, earlier than October 2026 for Sonnet 5.6. Its thinking is listed as Adaptive, not Adaptive (always on).